**Q: I reran setup for our Claude Enterprise MCP tunnel and it passed. Am I finished?**

One follow-up remains, and it depends on what you were doing beforehand. If setup interrupted an install or another procedure, go back and finish that work. For example, when you are rebuilding a lost Docker Compose `data/` directory, you still create both containers again after setup passes, unless switching CAs already did that.

If setup passed and interrupted nothing, check whether you should switch to a certificate authority (CA) that setup added. This follow-up applies whether you reran setup with Helm, Argo CD or Docker Compose.